Background calls may still be marked as running when an agent built on async tools for the Claude Messages API quits, normally or through an error. Record an ending for each one: real results for calls that completed, and a failed result for the rest. Then signal the work to stop and call `executor.shutdown(wait=False, cancel_futures=True)`. These results are added to `messages` without a request, for a later resend, so persist the list even when the loop failed. In Python, all of this belongs in `finally`.

```python
{"type": "tool_result", "tool_use_id": tool_use_id, "status": "failed",
 "content": "api: This tool call was stopped before it finished. Its outcome is unknown."}
```